**A lecturer cannot link a university mailbox**

Dr. Okafor pays for Claude Pro himself and wants Claude to search his university Outlook account for thesis correspondence. Nobody at the university has set anything up, and he expects his own subscription to be enough.

The feature he needs is Claude's Microsoft 365 connector, and it has two requirements for work or school accounts on every Claude plan, Pro included. First, he must authenticate with a Microsoft 365 account tied to a Microsoft Entra tenant, the university's own directory of accounts. Second, a Microsoft Entra Global Administrator must complete a one-time consent process before anyone in that tenant can connect. His next step is to ask the university's IT team to have a Global Administrator grant that consent. Moving to another Claude plan would not remove the requirement.